**`BetaManagedAgentsMcpOAuthUpdateParams` and `BetaManagedAgentsMcpOAuthRefreshUpdateParams`**

These two beta classes in the Anthropic Java SDK describe new values for an MCP OAuth credential that is already in a Claude Managed Agents vault, the store for MCP server credentials. `BetaManagedAgentsMcpOAuthUpdateParams` takes the new access token, expiry and refresh object. `BetaManagedAgentsMcpOAuthRefreshUpdateParams` is that refresh object and carries the new refresh token. They are distinct from the classes used at creation.

```java
var newAuth = BetaManagedAgentsMcpOAuthUpdateParams.builder()
    .accessToken("xoxp-new-...")
    .expiresAt(OffsetDateTime.parse("2026-05-15T00:00:00Z"))
    .refresh(BetaManagedAgentsMcpOAuthRefreshUpdateParams.builder()
        .refreshToken("xoxe-1-new-...")
        .build())
    .build();
```